`web_search` and `web_fetch` play different roles in `agent_toolset_20260401`, the prebuilt toolset of Claude Managed Agents. The `web_search` tool searches the web for information, so it serves to find pages. The `web_fetch` tool fetches content from a URL, so it serves to read that URL. Each can be enabled separately, depending on what the job needs.